A freshly built container crashes on Yuki's first agent call with `Native CLI binary for <platform>-<arch> not found`. The same code runs on her laptop. The difference is that her image build skips optional dependencies to stay small.

The TypeScript Agent SDK bundles a native Claude Code binary as an optional dependency, and the `query()` option `pathToClaudeCodeExecutable` is auto-resolved from that binary by default. Most installs never set it. It is needed if optional dependencies were skipped during install or the platform isn't in the supported set. Yuki points it at a separately installed `claude` binary:

```typescript
import { query } from "@anthropic-ai/claude-agent-sdk";

for await (const message of query({
  prompt: "Hello",
  options: { pathToClaudeCodeExecutable: "/usr/local/bin/claude" },
})) {
  console.log(message);
}
```

The same error appears in single-file executables made with `bun build --compile`. There, the fix is to embed the platform binary and pass this option the path returned by `extractFromBunfs()`.